Three developers share a repository but not their tools. Dev works in VS Code with GitHub Copilot, Hana uses Claude Code, and Tom uses OpenAI Codex. They keep three separately worded copies of the same agent instructions, one per tool, and the copies have drifted apart.

Agent Skills fit this team because they are an open format. A skill is a folder containing a `SKILL.md` file, which has a `name`, a `description` of when to use it, and a body of instructions. The same skill works in any compatible agent, and VS Code with GitHub Copilot, Claude Code and OpenAI Codex are all compatible.

The team merges the three copies into one `SKILL.md` and uses that same skill in each tool. For Dev's setup, the skill's folder goes under `.agents/skills/`, where VS Code looks by default.